**Q: "Default to using the search tool" has served us well for ages. Any reason to rewrite it for Claude Opus 4.6?**

Yes. Guidance written to make earlier models more thorough should be retuned for Claude Opus 4.6, because tools that undertriggered before are likely to trigger appropriately now. Leftover nudges such as "If in doubt, use [tool]" cause overtriggering, so remove them.

Replace your blanket default with a targeted instruction:

```text
Before: Default to using [tool]
After:  Use [tool] when it would enhance your understanding of the problem.
```

If Claude Opus 4.6 is still overly aggressive after the prompt cleanup, fall back on a lower `effort` setting.